Summarizing a long case file with every key point linked back to where it came from is one task Anthropic gives as an example. A second is answering detailed questions over a large corpus such as financial statements, with each element of the response traced to specific sections of the relevant texts. A third is customer support that draws on several product manuals, FAQs and support tickets and always cites the exact source. Anthropic named these three as use cases for Citations, its API feature announced on June 23, 2025.